A piano teacher named Ingrid uses Claude on the Free plan and has linked her Google Calendar to track lessons. She wonders whether talking aloud to Claude, instead of typing, would let her reach Gmail as well.

It would not change her allowance. In voice mode, Claude's beta feature for spoken two-way conversations, connected tools behave just as they do in text chat and follow the rules of the user's plan. The Free plan permits one connected tool, while paid plans permit more. Ingrid can therefore start voice mode with the sound wave icon and ask about tomorrow's lessons through Google Calendar. To have both Google Calendar and Gmail connected, she needs a paid plan, and that holds whether she speaks or types.